**Do I build the login screen myself?**

*So, I've put the Claude sign-in button on my site. I assumed I'd now design a form that collects the person's Claude credentials and an "allow" checkbox. Right?*

No form like that is needed. In Step 1 of Sign in with Claude (beta), your back end answers the button click with a 302 redirect that sends the browser to the authorization endpoint:

```text
https://auth.claude.com/oauth/authorize
```

The user signs in to Claude and approves your app there, on `auth.claude.com`. Your part of this step is to create the per-sign-in values, store them with the browser session, and put parameters such as your client ID, redirect URI, and scopes in that URL's query string. After approval, the browser returns to your redirect URI with a one-time code.